**In our Go client, an interrupt event has `ProcessedAt` equal to `time.Time{}`. Is that a parsing bug?**

No, that zero value is how Go represents an empty `processed_at`, the timestamp that Claude Managed Agents (beta) sets when an event finishes processing. Sending `user.interrupt` doesn't block: the send call comes back as soon as the events are queued, which can be before the agent has stopped. Until the agent applies the interrupt, the timestamp stays empty and the session's status stays `running`.

Each language spells the empty value its own way. It is `null` by default, `None` in Python and Rust, `nil` in Ruby, `Optional.empty()` in Java, and `time.Time{}` in Go. Read it as "queued, not yet applied", and don't treat the return of the send call as proof that the agent has halted.